**Twenty-three tools with the `retool_` prefix**

Twenty-three tools share the prefix `retool_` in one Claude marketplace listing. Six of them concern user invites, four concern resources, three concern apps and three concern workflows. Users, folders and environments have two each, and the organization has a single tool. Together these make up the tool list of the Retool plugin for Claude, which connects Claude to a Retool workspace.